The Clinical Trial Forecast copy-editing prompt, `copyedit_section.md` in Anthropic's anthropics/life-sciences repository, bans the simulation model's private vocabulary from the text of the report. The ban covers parameter ids, symbols (θ, K, W, R) and any label that the model gave to a component or a scenario. In their place, Claude as copy editor is told to say what the thing is and, for a scenario, what it assumes.